A version upgrade can raise the score while trimming cost, or keep the score steady while cutting cost more deeply. Anthropic saw both patterns at default effort on its SWE-bench Pro coding subset, whose scores cannot be compared with the public leaderboard. Five more points with a 16% lower cost per solved task came from replacing Claude Sonnet 4.6 with Claude Sonnet 5. Roughly level scores with a 43% lower cost per solved task came from replacing Claude Fable 5 with Claude Fable 5.1.